A beekeeping cooperative's developer is drafting a hive-records assistant on Amazon Bedrock's `bedrock-runtime` endpoint. The wish list says that Claude should reason through tricky diagnoses, return inspection results in a fixed shape, point to the handbook passage behind its advice, keep notes, and edit record files.

Each wish lines up with a feature supported for Claude on this endpoint. Requests use the Messages API. Thinking covers the reasoning, structured outputs cover the fixed shape, and citations cover the pointers into the handbook. Tool use is supported as well, including the Memory tool for notes, the Text editor tool for files, the Bash tool and the Computer use tool.

The limit is server-side tools: code execution, web search, web fetch and advisor are not supported on `bedrock-runtime`. For anything else, check the Availability section on the feature's page.